**Case artifacts in an eval report**

Case artifacts are files attached to or produced by an eval case for a Claude-powered app: input PDFs or images, generated HTML, SVG or plots, and files that the model wrote. In the `/claude-api build-eval` workflow, the full viewer of `report.html` renders them in its Transcripts tab once the `attachments` slots are filled. With the lite report, the artifact paths have to be given separately in the handover message. Either way, reviewers must be able to see the artifacts before they approve the grading.